After trimming the list of paths her agent may write to, a security engineer named Leila finds that it can still read, write and search files but can't run a single shell command. In the `openshell/` demo of anthropics/claude-quickstarts, every bash call returns:

```
bash: start bash pty: open /dev/ptmx: permission denied
```

The demo confines each NVIDIA OpenShell sandbox with `policy.yaml`, and Leila removed `/dev/ptmx` and `/dev/pts` from its `read_write` entries. The worker, the `ant beta:worker run` process inside the sandbox, runs bash on a pseudo-terminal and needs both paths. Read, write and grep keep working without them.

She puts both paths back under `read_write`. Then she tests with a new session, because file rules are fixed once a sandbox has started and the existing sandbox keeps the rules it began with.